The exit code of an EDR (endpoint detection and response) install script is available on Claude Desktop's failed install event, in `exit_code`, for two reasons: `script_not_started` and `script_exit_nonzero`. Those two share a failure kind with `script_timeout`, `script_signaled` and `script_outcome_unknown`. The kind covers a script that failed after running, one that Claude's virtual machine was unable to start, and one that the VM lost track of. Its `edr_outcome_kind` value is `script_failed`.